The probe-sdk skill belongs to the partner-built Zoom plugin, a Claude plugin for planning, building and debugging Zoom integrations. It lives in Anthropic's knowledge-work-plugins GitHub repository at `partner-built/zoom-plugin/skills/probe-sdk/SKILL.md`. The skill serves as a background reference for the Zoom Probe SDK, and its subject is preflight diagnostics: checks run on user devices and networks before a meeting or session workflow begins.